Sofia, a systems administrator, wrote a hookify rule for recursive deletes. The message appeared, yet the command ran anyway, and she wants it stopped outright.

Her rule had no `action` field. In the hookify plugin from Anthropic's claude-plugins-official repository, `action` is optional and defaults to `warn` when omitted. The writing-hookify-rules skill describes its two values. With `warn`, the message is shown but the operation is allowed. With `block`, the operation is prevented for PreToolUse, the check before a tool runs, and the session is stopped for Stop events.

To prevent the delete, Sofia adds the field:

```markdown
---
name: block-dangerous-rm
enabled: true
event: bash
pattern: rm\s+-rf
action: block
---

Dangerous command detected!
```